A beekeeping cooperative's hive-log assistant accepts a member's question and then does nothing. The app shows no error, and the status reads `idle` with a `requires_action` stop reason moments after a server took the job.

With self-hosted workers in Claude Managed Agents (beta), this pattern shortly after a claim points to a memory store that could not be mounted. The worker writes the failure to its log and fails the work item, and the session emits no error event.

Recovery goes in this order:

1. Read the worker log for the cause: a missing per-session `secret`, a directory already at the store's path, or no permission to create directories under `/mnt/memory`.
2. Fix that cause on the host.
3. Send the session a `user.interrupt` event.

The session's work is queued again, and the next worker that claims it retries the mount.